A purchasing tool lets an agent request sign-off through a custom tool, and the backend places the order as soon as a result reading "approved" shows up in the event history. The developer wonders whether that is enough evidence.

It isn't, in a Claude Managed Agents session created with async tools, where the agent keeps working and runs scripts while calls are open. A script can send a custom tool's result itself if its calls can use a credential that the API accepts for that. A `user.custom_tool_result` in the history is therefore no proof that anyone approved.

If a result appears before the backend has sent its own, it came from somewhere else. For a result that appears later, the call ID doesn't reveal who wrote it. The backend should record the approvals it grants and check that record in the code that places the order.